The chair of a shipping company's board notices any change in how resolutions are worded. The company's corporate secretary wants to know how closely a drafting assistant will study the past records she uploads.

In the corporate-legal plugin of Anthropic's claude-for-legal repository, the cold-start-interview skill tells Claude what to extract from these seed minutes. The list covers overall structure and section order; header format (company name, meeting type, date, location); attendance format; and discussion depth, whether long-form narrative, action minutes or hybrid. It also covers resolution language in its exact phrasing, such as "RESOLVED, THAT" or "BE IT RESOLVED", the exhibit referencing convention, signature block format, and standard recitals or boilerplate that appear in every set.

The result is written as a `**Minutes template:**` block in `## Board & Secretary`, and the board-minutes skill builds its drafts from the extracted format.